Runway Agent, the Claude-powered agent at the center of the Runway Creative platform, can extend an ad that already performs well. According to Runway's Claude Marketplace listing, it takes a winning ad and turns it into new hooks, formats and languages for every channel. The listing names this capability "Scale what works."